**Q: Does `claude agents --effort` take `ultracode`? I tried it once, got no error, and nothing seemed different.**

It does from Claude Code v2.1.210 onward. That release made `claude agents --effort` accept `ultracode`. Earlier versions silently dropped the value, which matches what you describe: no error message, and no effect.

```bash
claude agents --effort ultracode
```

The `claude agents` command opens agent view, the single screen for dispatching and managing background Claude Code sessions, and agent view is in research preview. If you first tried the flag on a version older than v2.1.210, the value was discarded, so try it again on v2.1.210 or newer.